`tools` is the tool configuration option in the TypeScript Agent SDK. It accepts either an array of tool names or the preset object `{ type: 'preset', preset: 'claude_code' }`, which provides Claude Code's default tools. A second option, `toolConfig`, takes a `ToolConfig` value and configures how the built-in tools behave. Both default to `undefined`.

```typescript
import { query } from "@anthropic-ai/claude-agent-sdk";

const result = query({
  prompt: "Clean up the build scripts",
  options: { tools: { type: "preset", preset: "claude_code" } },
});
```